Pub-trivia questions generated by an agent kept matching a well-known quiz site, so the developer banned that site. Identical questions showed up the next week, this time pulled from an archived copy.

A `blocked_domains` list on a Claude Managed Agents (beta) web tool covers the hosts it names plus their subdomains, and no other host. Web archives, caches, mirrors, and related domains that were never listed can still deliver the same content to the agent, which is why the list should not be relied on for security. The developer gets firmer control by reversing the approach: set `allowed_domains` on `web_search` and `web_fetch` and name the reference sites that are trusted. In the SDKs, the two fields are `blockedDomains` and `allowedDomains` in Java and PHP, and `BlockedDomains` and `AllowedDomains` in C# and Go.